**I want Claude Mythos 5.2 to reuse its earlier reasoning inside Managed Agents. Where can I get that, and which other models qualify?**

Use the Claude API or Claude Models on Google Cloud (Anthropic managed). The feature involved is preserved thinking, which determines whether Claude can use thinking blocks sent back from previous turns. Both platforms offer it in the Messages API and in Managed Agents, for the same nine models:

* Claude Fable 5.2 and Claude Fable 5.1
* Claude Mythos 5.2 and Claude Mythos 5.1
* Claude Opus 5.6 and Claude Opus 5.5
* Claude Sonnet 5.6 and Claude Sonnet 5.5
* Claude Haiku 5.5

Be careful with the Google Cloud name. The Google managed offering has preserved thinking for these nine models too, but only through the Messages API.